Every time the policy for coding tools changes, Tomasz, an endpoint engineer at an insurance firm, edits a JSON file and pushes it to two hundred laptops. He wants to stop shipping that file.

The file is Claude Code's `managed-settings.json`, and in a Claude Desktop third-party (3P) organization the Enterprise Admin Console can take over its job. Tomasz moves most of those settings into the console and then removes the file from developers' computers. From then on, developers get the settings when they sign in to the organization from Claude Code, in the terminal or in VS Code.

Removal matters, because a computer that still has Claude Code managed settings ignores the console completely unless those settings name the organization. If Tomasz needs a setting that the console can't set, he keeps managed settings on the computer and names his organization in them.